A maintenance planner's plant runs on a little-known maintenance package from a regional vendor. She expects to be told to switch to something more common.

The `onboarding` skill of the Claude for Manufacturing plugin rules that out. When a user names a system the plugin has never heard of, the skill tells Claude to accept it, record it, run it on exports and give it a row in Step 12. Claude is never to steer the user toward one of the four supported connectors (Microsoft 365, Oracle NetSuite, Infor M3 and Autodesk Fusion).

Step 12 produces the connector options table, with one row per named system outside those four, under these columns:

*System · What exists · Route · Next step*

Onboarding only reports these options and never connects. The plant chooses, and the `custom-connector` skill does the work.